A founder of a logistics software startup has one customer that fits the product perfectly, a regional cold-storage operator. When he filters company lists by industry, "transportation" returns thousands of firms that look nothing like that customer.

The Company Lookalike feature of Enrichley, a plugin on the Claude marketplace for finding B2B (business-to-business) leads, starts from the customer instead of a category. He gives Enrichley one customer website. According to Enrichley's listing, Company Lookalike analyzes what that business actually does, then finds and scores similar companies, going beyond broad industry labels and keyword filters.

He makes the request in plain language inside Claude. Previews within his free allowance and quotes are free, and he reviews the quantity and maximum credits and confirms before any paid search runs.